**Can someone paste one whole command I can run to say hello to Claude? Total beginner, and the fragments are confusing me.**

This is a complete cURL call to the Claude Messages API. It assumes that your key is already in the `ANTHROPIC_API_KEY` environment variable.

```bash
curl https://api.anthropic.com/v1/messages -H "Content-Type: application/json" -H "x-api-key: $ANTHROPIC_API_KEY" -H "anthropic-version: 2026-10-21" -d '{"model":"claude-opus-5-6","max_tokens":16000,"messages":[{"role":"user","content":"Hello"}]}'
```

The command has three parts. First comes the URL. The three `-H` flags set headers for the body format, the API key and the API version. The `-d` flag carries the JSON body, which names the model `claude-opus-5-6`, sets `max_tokens` to 16000 and holds a `messages` array with one user message. Replace `Hello` with your own question.